After deploying a Claude Enterprise MCP tunnel, an administrator may review the installation and notice that a domain, or perhaps an ID, isn't the one intended. Because setup stores such a value, the stored copy is the thing that has to change. The error is fixable: the administrator corrects what setup saved. Anthropic files this procedure under the heading Wrong domain or ID, which applies to either kind of value.